Priya administers Slack tooling for a support team and has three vendor logins to give Claude. The ticketing vendor issued an API key, an older inventory system uses HTTP Basic authentication, and an SMS service wants its token in the query string.

Each of these fits a custom connector in Claude Tag, the kind of connector used for services missing from the **Add a connector** list. What differs is the **Credential type**:

- **Bearer** suits the ticketing API key. It covers API keys and OAuth bearer tokens, and it fits most SaaS REST APIs.
- **Basic** suits the inventory system, since it is for HTTP Basic authentication.
- **Body parameter** suits the SMS service. It is for a token the API expects in the request body or query string instead of a header.

Priya needs the **Owner** role or the **Claude Tag Admin** permission to add them.